**Rather than pointing to a file, can my MCP tool include the file's contents in its result?**

It can. The Model Context Protocol (MCP) specification version 2026-07-28 says resources MAY be embedded in a tool result, using a suitable URI scheme, to provide additional context or data. The content item has type `resource`, and a nested `resource` object holds the URI, the MIME type and the text:

```json
{
  "type": "resource",
  "resource": {
    "uri": "file:///project/src/main.rs",
    "mimeType": "text/x-rust",
    "text": "fn main() {\n    println!(\"Hello world!\");\n}"
  }
}
```

One expectation comes with this: servers that use embedded resources SHOULD implement the `resources` capability. Embedded resources also accept the same annotations as regular resources.